So that an owner never has to make the same correction twice, Claude is instructed to follow up on each edit to a draft by asking the reason for it and writing that reason down. Earlier entries stay in place: new ones are added to the Updated line of the owner's voice profile so the reasoning behind past changes can still be read. These upkeep rules come from `voice-profile.md`, the shared voice file of Anthropic's Small Business plugin.